A podcast-hosting team exposes two private services to Claude: a transcript search built with FastMCP and an older analytics server. A developer copied the first address, changed only the name at the front, and can't tell whether the ending suits the second server.

Both sit behind an MCP tunnel on Claude Platform (research preview), which reaches private Model Context Protocol (MCP) servers. The URL has two parts with different origins. The host is `<subdomain>.<your-tunnel-domain>`, and the proxy, Anthropic's routing component in your network, routes on that hostname. The path is decided by the upstream MCP server, since the proxy forwards it untouched.

FastMCP's `streamable-http` transport serves at `/mcp`, so transcript search looks like this:

```
https://transcripts.YOUR_TUNNEL_DOMAIN_HERE/mcp
```

Other servers might serve at `/` or a custom path. The developer should look up the analytics server's path in that server's own documentation.